Workspace archiving on Claude Platform is not a way to erase data. An archived workspace keeps its files and message batch results, but you can't download or delete them anymore. This matters when you archive a workspace so that the end customer's user profile attached to it can be deleted. Beforehand, retrieve whatever you still need from the workspace and delete whatever you have to erase. The archive itself can't be undone.